Users of a podcast show-notes app paste in a link to a guest's biography page, and the agent has to read that page before drafting an introduction. The developer wonders how much web access to grant.

Claude Managed Agents splits web access between two tools in the prebuilt `agent_toolset_20260401` toolset. `web_fetch` reads a URL, while `web_search` finds pages. Since the link is always supplied, this job needs only the first, switched on with `enabled: true` in `configs`:

```yaml
type: agent_toolset_20260401
configs: [{name: web_fetch, enabled: true}, {name: web_search, enabled: false}]
```

If the app later had to locate biographies itself, `web_search` would earn its own `enabled: true`. Each web tool should be enabled only when the job specifically needs it. Calling an agent general-purpose or open-ended does not justify web access, and in that case both stay off.